**Topics and breakdowns in the Demographic and Health Surveys MCP**

The Demographic and Health Surveys (DHS) MCP, a Model Context Protocol integration listed on the Claude marketplace, is built to answer questions on fertility, mortality, maternal and child health, nutrition, family planning, and more. It does so by letting AI tools query the DHS Program's public aggregate-indicator API. Its results can be disaggregated, meaning broken out into subgroups, along four dimensions named in the listing: sex, age, residence, and wealth.